**Activity log of a `continue_conversation=True` call**

`send_query()` with `continue_conversation=True` carried a follow-up question in the Claude Cookbook recipe "The one-liner research agent" (September 12, 2025), written in Python with the Claude Agent SDK. The preceding question asked what Anthropic is. For the follow-up, the activity log (the module's real-time display of what the agent is doing) showed only a thinking line and no new call to WebSearch, the built-in web search tool. This describes one recorded run.

```python
result2 = await send_query(
    "What are some of their products?",
    continue_conversation=True,
)
```

```
🤖 Thinking...
```